Hosting a community game server means reading patch notes and then checking what the machine runs. One hobbyist admin does this with two separate Claude scripts, one for web pages and one for shell commands, and pastes text between them.

One Claude API request can offer both abilities. The `tools` list accepts a server tool, which Anthropic executes, next to a user-defined client tool, which the admin's code executes. In Python:

```python
tools = [
    {"type": "web_fetch_20250910", "name": "web_fetch", "max_uses": 5},
    {
        "name": "run_command",
        "description": "Run a shell command on this computer and return its output.",
        "input_schema": {
            "type": "object",
            "properties": {
                "command": {"type": "string", "description": "The command to run"}
            },
            "required": ["command"],
        },
    },
]
```

If Claude calls both in parallel, the response stops with `tool_use` and the fetch waits. The script runs the command and returns only its `tool_result`, with the same `tools`.